**A shared Claude artifact looks nearly empty**

An artifact that appears blank to a signed-out visitor may keep most of its content in saved information, which stays hidden until the person signs in to Claude. After signing in, someone from outside your organization can read that information but not edit it. Both outsiders and signed-out visitors also go without comments and without the parts powered by Claude or connected apps. This reduced view applies to artifacts opened through "Anyone with the link." For Pro, Max, and Ultra plans, every person except you counts as outside.